**Separating teams or environments within one organization**

Suppose a research team and a backend team share one Claude Console organization, and each should have its own API keys, spend limits, rate limits, and usage reports. The same need arises when a sandbox environment sits beside production. Neither case calls for a second organization, because the Claude Console divides all four of those things by workspace. Giving every team, or every environment, a workspace of its own is the common arrangement.